`reference/anomaly_rules.md` is a reference file of the payroll-prep skill in Anthropic's small-business plugin (repository anthropics/knowledge-work-plugins). It holds the full anomaly check that Claude runs over timesheets to find entries that look wrong. The same file covers the edge cases in calculating hours: rate changes in the middle of a week, days split across multiple jobs, and shifts that cross midnight.